**Q: Is it true that citations from the corporate-legal plugin get marked as unverified unless I hook up some research service?**

That matches what the plugin says. In Anthropic's claude-for-legal corporate-legal plugin, the cold-start-interview setup skill tells Claude to prompt you to connect a research tool before your first diligence extraction or consent. The prompt explains the difference: "Without one, I'll flag every citation as unverified — with one, I verify them against a current database." How you connect depends on where you work. In Cowork, go to Settings → Connectors. In Claude Code, authorize the tool when a skill prompts you. The prompt is given near the end of setup, before the active modules are shown.